Visibility is the setting that decides who can open a shared Claude Code cloud or Remote Control session. Enterprise and Team plans offer **Private** and **Team**, while Max, Ultra, and Pro plans offer **Private** and **Public**. A link fails for a recipient when the session is **Private**, when that person isn't signed in to claude.ai, or when the link is a **Team** link and the person is outside the sharer's organization.